Someone building an app with Vercel's AI app builder may want to bring in a design, open a chat and manage it, send prompts, and then see a live preview of the generated app. According to an entry in the Claude marketplace, one server covers each of these steps in a single place. That server is v0 MCP, Vercel's official MCP server for v0.